**How to apply the right playbook in an nda-review triage**

The nda-review skill in Anthropic's commercial-legal plugin (claude-for-legal repository) sorts inbound NDAs into GREEN, YELLOW or RED using a team's playbook, its recorded contract positions. The skill directs Claude through these steps before triage.

1. **Establish the side.** The company is sales-side when the counterparty is a vendor or partner evaluating the company's product, and purchasing-side when the company is evaluating theirs. A mutual NDA has a side too, determined by whose paper it is and which way the evaluation runs. Claude should ask when the answer is not obvious.

2. **Open the matching section.** Claude reads `### Sales-side playbook` or `### Purchasing-side playbook` from the config and names the side in the output, so the reviewer can tell which playbook was applied.

3. **Stop if the side is empty.** A side marked `[Not configured]` blocks triage. Claude tells the user to run this command first:

```
/commercial-legal:cold-start-interview --side <side>
```

4. **Read the triage positions.** The source of truth for the three ratings is `NDA triage positions`, found under the matching side of `## Playbook` in this file:

```
~/.claude/plugins/config/claude-for-legal/commercial-legal/CLAUDE.md
```

5. **Fill any gap.** If that section does not exist yet, or says nothing about a term in the NDA under review, such as a survival period, Claude asks the user when the term should be GREEN, when YELLOW and when RED. It writes the answer into the same file so the next review is consistent, then continues using the new position.